**Lab session: a disposable run against GitHub's MCP server (Claude Managed Agents, PHP)**

This lab starts a session, lends it a file and removes everything temporary afterwards. It uses the beta namespace of the Claude PHP SDK 1.0.0+ (earlier versions need `type:` on most `::with()` calls). You need an existing `$environment`, an uploaded `$file`, and a `$vault`, the object that stores credentials for the MCP server's URL.

**Step 1: confirm the agent.** Agents are created once and reused by ID. The lab's agent is named 'GitHub Assistant', runs on `claude-opus-5-6`, and was created with these two entries, using classes from `Anthropic\Beta\Agents`:

```php
// in mcpServers:
BetaManagedAgentsURLMCPServerParams::with(name: 'github', url: 'https://api.githubcopilot.com/mcp/')
// in tools:
BetaManagedAgentsMCPToolsetParams::with(mcpServerName: 'github')
```

Neither entry contains a token, because authentication belongs in the vault.

**Step 2: start the session.** Import `BetaManagedAgentsAgentParams` from `Anthropic\Beta\Sessions` to give both the agent's ID and its version.

```php
$session = $client->beta->sessions->create(
    agent: BetaManagedAgentsAgentParams::with(id: $agent->id, version: $agent->version),
    environmentID: $environment->id,
    asyncTools: ['type' => 'enabled'],
    vaultIDs: [$vault->id],
);
```

**Step 3: attach a file afterwards.** The session was created without any mounted file, and one can still be added while it is open.

```php
$resource = $client->beta->sessions->resources->add($session->id, type: 'file', fileID: $file->id);
echo $resource->id; // "sesrsc_01ABC..."
```

**Step 4: detach it and delete the session.**

```php
$client->beta->sessions->resources->delete($resource->id, sessionID: $session->id);
$client->beta->sessions->delete($session->id);
```

**Step 5 (optional): remove the environment.** `$client->beta->environments->delete($environment->id)` is allowed only when no sessions reference the environment. If classmates share yours and still have sessions on it, leave this step out.